**Keeping `tools` stable from the first request**

To protect a prompt cache in a Claude Messages API conversation with async tools (tools whose calls can still be running while the conversation continues), settle the waiting mechanism at the start. It can be tempting to offer Claude a way to wait only once a slow call has begun, but that edit to `tools` invalidates what was cached. The entry in question is the wait tool, and it belongs in the very first request.